Several analysts share Omar's weather-data server, and he worries that the whole process stalls whenever it downloads signing keys to check someone's login. His check calls the key lookup directly inside an async method.

The concern is justified for a Model Context Protocol (MCP) server written with the Python SDK and PyJWT. PyJWT's `PyJWKClient`, which retrieves the authorization server's published keys, blocks while it fetches them. Since `verify_token` is async, the call should be kept off the event loop with `asyncio.to_thread`:

```python
import asyncio

async def verify_token(self, token: str) -> AccessToken | None:
    signing_key = await asyncio.to_thread(
        self.jwks_client.get_signing_key_from_jwt, token
    )
    ...
```

Here `self.jwks_client` is the `jwt.PyJWKClient` created in the verifier's constructor. Omar passes the method and the token as separate arguments, then hands `signing_key` to `jwt.decode`.